**Q: If an employee matches two rules in the Claude in Office Python bootstrap server, I assume the more specific one takes priority. Correct?**

No, order decides it. In the `config.py` of the Python reference server in anthropics/financial-services, `RULES` is the access table that determines each employee's `skills` and `mcp_servers`, and the first matching rule wins. An employee who matches two rules gets whichever one appears earlier in the table, so a narrow rule has to sit above a broader rule that covers the same people. At the bottom is a rule with an empty condition, `when: {}`, which is the default for callers who matched nothing above it.